The crossword desk at a puzzle publisher wants Claude Opus 5.6 to propose clues. The publisher has Legacy ZDR, meaning a zero data retention arrangement other than Enterprise Frontier Safeguards ZDR, and has learned that its arrangement doesn't cover this model. The desk wonders whether the project is dead.

It can go ahead through a workspace setting. Enable 30-day retention for one workspace, then make the `claude-opus-5-6` calls from that workspace, which satisfies the model's data retention requirement.

Pick the workspace carefully. The 30-day setting covers the entire workspace, so everything running there falls under it, not only the clue generator. If the publisher has another workload that has to stay on Legacy ZDR, that job belongs in a separate workspace and on a model that doesn't require retention.